**I thought the Claude Plugins API needed a beta header on every call. Do I have to send `ce-plugins-2026-09-01` when I upload a plugin version?**

You don't have to. On Plugins API requests, including Create Plugin Version (`POST /v1/organizations/plugins/{plugin_id}/versions`), the header `anthropic-beta: ce-plugins-2026-09-01` is accepted but optional, so a script that already sends it can leave it in.

One rule applies if you drop it: a request without that beta header must send the `anthropic-version` header. For example:

```bash
curl https://api.anthropic.com/v1/organizations/plugins/$PLUGIN_ID/versions \
    -H 'Content-Type: multipart/form-data' \
    -H 'anthropic-version: 2026-10-21' \
    -H "Authorization: Bearer $ANTHROPIC_API_KEY" \
    -F 'files[]=@/path/to/file'
```

Either way, the Plugins API is available only to Claude Enterprise organizations without HIPAA readiness enabled.